Staying in control of what changes in a file depends on seeing an edit before taking it. For that reason Claude's work appears as highlighted cells in Google Sheets, new slides in Google Slides and suggested edits in Google Docs ahead of acceptance, and the person working in the file may accept or edit each one. This review step is part of Claude for Google Workspace, which is in beta.